Copying the ID line from one reply event into the other is an easy slip when handling custom tools in Claude Managed Agents, because the value is identical while the key is not. Take an `agent.custom_tool_use` event with the ID `sevt_abc123`. The TypeScript SDK reply objects for approving it and for returning its output are:

```typescript
// approval
{ type: "user.tool_confirmation", tool_use_id: "sevt_abc123", result: "allow" }
// output
{ type: "user.custom_tool_result", custom_tool_use_id: "sevt_abc123",
  content: [{ type: "text", text: "All 42 tests passed." }] }
```

The approval's key is `tool_use_id`, even for a custom tool, and the output's key is `custom_tool_use_id`.